**Worked example: pausing your Claude Code hooks while debugging**

Priya suspects that one of her project's hooks is interfering with a Claude Code session. She wants them off for an afternoon without deleting their definitions, which is the purpose of `disableAllHooks`. She adds it to `.claude/settings.local.json`:

```json
{
  "disableAllHooks": true
}
```

The key is a Boolean that any settings file accepts, and it is unset by default, so hooks normally run. Had another file also set it, the value with the highest precedence would apply. Here no other file does.

**What stops.** Her project and local hooks are off, and in most cases user and plugin hooks are too. Her custom status line and custom file suggestion command are off as well. The mods she installed herself also stop; mods are plugins whose code registers hooks.

**What continues.** Priya's company deploys managed settings, and her local file cannot disable managed hooks, since only managed settings can do that. Hooks from plugins force-enabled in managed `enabledPlugins` keep running, as do Agent SDK hooks. The company's mods stay active. Mods built into Claude Code also keep running, each controlled by its own switch. If an administrator set the key in managed settings instead, the mods in every installed plugin would stop, the company's among them.

**Side effects she notices.** Opening `/hooks` shows a notice rather than her list of hooks. The `/goal` command won't run, because it relies on hooks; it would be equally unavailable on a machine where `allowManagedHooksOnly` is set.

When she finishes, Priya removes the key and her hooks run again.